Only a direct connection to the Claude API, signed in with a Claude Enterprise account, lets Claude Code apply an organization's HIPAA configuration. Sending traffic through a cloud provider or gateway leaves Claude Code usable but not eligible. The excluded routes are Amazon Bedrock, Google Cloud's Agent Platform, Microsoft Foundry, Claude Platform on AWS, a Claude apps gateway, an LLM gateway, and any other custom `ANTHROPIC_BASE_URL`.